**Analytics charts with a screen reader: readable or not?**

*Claude for Government Admin Console. I assumed the charts on the Analytics page are purely visual and that I can't get at the numbers behind them with a screen reader.*

You can get at them. Claude for Government release 2026.08.25.2 added text alternatives to the charts on the Admin Console's Analytics page. With that change, a screen reader announces each chart by name, so you know which one you've reached, and it can read the chart's plotted values as a table. The figures drawn in the chart are therefore available to you without seeing it.